**Why disconnecting the Microsoft 365 connector doesn't reset permission**

Deleting mail, deleting files, creating a mail filter and making a sharing link are all actions that Claude could repeat without a prompt after reading, for example, an email that steers it that way. This becomes possible once a user of Claude Desktop 20.12914.0 or later approves the matching local Microsoft 365 connector write tool for more than one call. Switching to a different account leaves that permission in place, and so does disconnecting the connector. Permission of this kind is called an approval that lasts.